MCP connectors connect Claude Code to external services such as Slack, Linear, and Google Drive. They are one of the parts of a cloud scheduled task (formerly a routine), whose saved configuration consists of a prompt, one or more repositories, and a set of connectors, packaged once and run automatically. Cloud scheduled tasks in Claude Code are in research preview and available on Pro, Max, Ultra, Team, and Enterprise plans.